Overnight, a game studio's build-fixing agent works through a bash and text editor harness for hundreds of turns. Since the move to Claude Fable 5.1, the runs have more turns, and each turn tends to read a single file even when several related ones clearly come next.

This matches a known trait of the model's parallel tool use, the Claude API behavior of issuing several tool calls in one response. Claude Fable 5.1 may make fewer parallel tool calls than earlier models. The difference is most noticeable in long agent loops where the next reads are only implied: custom coding agents, bash and text editor harnesses, and computer use.

The remedy is prompting. Add an instruction that tells Claude Fable 5.1 to batch independent tool calls in the agent loop. Standard function calling is unaffected, so the studio's simple player-lookup endpoint on the same model needs no such change.